**Where do I check how much of my limit is left?**

*Hi, my company runs Claude Desktop through an LLM gateway and I keep worrying that I'll run out halfway through a task. Can I see where I stand?*

Open **Settings > Usage** in Claude Desktop. That page lists your own limits, with the share you've used, the time each limit resets, and your spend. The app also puts a notice above the message box when you come close to a limit.

Whether you see this depends on your company's setup. A Claude apps gateway that sets a spend limit needs nothing more, while another gateway has to answer Claude Desktop's usage request. If you connect with a static API key or the `x-api-key` auth scheme, the app doesn't request limits.